A product designer wonders why an agent with access to email and payments doesn't simply ask permission before every single step, since that sounds like the safest option.

Anthropic's reason, for Claude Duet, is approval fatigue. The company calls it a serious issue, because too many requests teach people to tap through them, sometimes without adequate consideration. An agent that acts while someone is away has to know when to stop and ask, and it has to do so at the right cadence.

Anthropic says it spent a lot of time calibrating how often Claude Duet asks for approval. The designer shouldn't treat the current frequency as final, because Anthropic plans to continue adjusting this calibration over time.